**I typed an OAuth client secret when adding an MCP server to Claude Code. Is it now sitting in my config file?**

No, Claude Code doesn't write the client secret to your config. It stores the secret securely in one of two places: the system keychain on macOS, or a credentials file. That is why you won't find the value among the server's settings after adding it with the `--client-secret` flag. When you sign in to the MCP server later, through `/mcp` or `claude mcp login`, Claude Code uses this stored secret and doesn't ask you to enter it again.